**We inject today's date into the system prompt every turn. Works on Sonnet 5.5, so safe on 5.6?**

Passing on Claude Sonnet 5.5 doesn't make it safe. Whenever a Messages API request returns a thinking block to the model, the API checks that everything ahead of that block is as it was: the system prompt, the tools, and the earlier messages. A system prompt whose text has changed since the block was produced fails the check. By default, Claude Sonnet 5.6 then returns a 400 error saying the block is "bound to a different conversation."

Claude Sonnet 5.5 might accept that very request, so the problem can stay hidden until you switch. Before changing models, search your code for anything that edits earlier turns, including the prompt and the tool definitions.